**Q: Leaving Graph aside, what does Claude do in the main LaunchNotes product?**

Anthropic's case study lists three Claude-powered features in the core LaunchNotes product. One is an embedded AI writing assistant that can turn any PRD (product requirements document) or tech spec into a marketing-grade announcement in seconds. Another is a direct Jira integration that creates announcements automatically from any epic or set of issues. The third handles Loom videos, transcribing them and synthesizing an announcement. All three produce announcements, which fits the core product's role as LaunchNotes' product announcements platform and the place where the company first used Claude.